Sweeping effort levels on an eval is how a developer finds the right effort for a Claude API workload. Effort sets how many tokens the model spends, and an eval is a set of test tasks whose results are scored. The sweep runs those tasks at each candidate level and compares outcomes. When seconds are being measured, the runs should be interleaved in time, alternating among the levels, and not arranged so that one level is completed before the next begins.